**Lines that neither the user nor Claude wrote**

The text `[system prompt content not shown]` in a Claude Enterprise local session transcript was not typed by a user or generated by a model. The Compliance API endpoint writes it as a stand-in for the system prompt. It likewise inserts a note at the point where a client compacted or rewrote the conversation history partway through a session. Such records have a `null` `model`, and they can be told apart from conversation turns by their `provenance.type`, which is `synthetic_marker`.